A new marketing coordinator keeps hearing coworkers mention ready-made add-ons that make Claude better at particular jobs. He has been searching the web and asking around the office for a list, without finding where in Claude to look.

What he is after is the directory of skills. Skills are folders of instructions, scripts, and resources that Claude loads dynamically to improve its performance on specialized tasks. To discover the ones available, he follows these steps in Claude:

1. Go to the skills page.
2. Click "+".
3. Click "Browse skills", which opens the directory.

The Skills Directory features professionally built skills from partners such as Notion, Figma, and Atlassian. Skills are available on the Free, Pro, Max, Ultra, Team, and Enterprise plans, and code execution must be enabled to use them.